**`MCP::Tool::Response.new` with `structured_content`**

`MCP::Tool::Response.new` builds a tool's result in the Ruby SDK for the Model Context Protocol (MCP), version 1.6.0 or higher. For a tool that declares an output schema, it carries the result in two forms. The first argument is the content array, holding text for the model to read. The `structured_content:` keyword holds the same data as JSON that matches the output schema, for applications to use directly.

```ruby
MCP::Tool::Response.new(
  [{ type: "text", text: text }],
  structured_content: { alerts: alerts }
)
```